**The extra step for Enterprise custom roles**

An IT administrator at a research institute, who is an Owner of its Enterprise plan, has allowed automatic rechecking of analyses for the organization. The chemistry group still reports that its members can't use it. The institute assigns custom roles to its staff.

Claude Science auto-review, which has Claude check its work after running code, needs two settings in an Enterprise organization that uses custom roles. The first is **Auto-review for Claude Science sessions** under **Organization settings > Claude Science**. In addition, **Auto-review** under **Claude Science in Claude** must be turned on for the roles that need it. Custom roles are at claude.ai/admin-settings/roles.

Auto-review isn't available to every Enterprise organization yet, and it can increase the organization's spend. Members without access can still run the Reviewer on demand.